**Reading a provider refusal as a user and as an administrator**

A help-desk technician named Marek receives a ticket with only the first line of a Claude Code error: `Your organization's managed settings allow Claude Code to use: Anthropic API, Amazon Bedrock.` He wants to know who should act.

This refusal comes from `allowedProviders`, a list of permitted API providers in the organization's managed settings. It appears when the session's provider isn't listed, or when its endpoint isn't pinned the way the entry requires. The rest of the message carries instructions for both audiences, so Marek asks for the full text.

* The user follows the steps under `To continue:`.
* Whoever administers the settings reads the lines that start with `Admins:`, which name the entry to add or the value to pin.

Marek walks the developer through the `To continue:` steps and passes the `Admins:` lines to the settings owner.